Batch items are a poor test of the Claude Sonnet 5.6 prefix check, the Messages API test that nothing before a returned thinking block has changed. By default, an item that fails the check inside a batch returns no error, and the API can drop its failing thinking blocks. Run the migration test with requests sent outside a batch, where a failure shows up by default as a "bound to a different conversation" 400 error.